`anthropic.DefaultClientOptions()` is applied automatically by `anthropic.NewClient` in the Anthropic Go SDK v2, so its result should not be handed to `NewClient` again. If it is, the credential that it finds in the environment counts as one the caller passed. That matters in v2 because a Claude API client holds one credential, and two passed credentials make every request fail.

```go
// No DefaultClientOptions() needed
client := anthropic.NewClient(option.WithAPIKey(apiKey))
```